**Fable and Mythos on `bedrock-runtime`: which versions have thinking titles, and will the header bounce?**

Five models across those two families are listed. Amazon Bedrock's `bedrock-runtime` endpoint offers thinking titles in beta on the Messages API for Claude Fable 5.2, Claude Fable 5.1 and Claude Fable 5, along with Claude Mythos 5.2 and Claude Mythos 5.1. Thinking titles are the brief status lines that stream while Claude works through its reasoning.

None of these five carries the header-rejection caveat. That warning, that the `thinking-display-titles-2026-12-01` header might be rejected with a 400 error on this endpoint, is attached to Claude 4.6 and earlier models. You still need to send the header with each request, stream it, and set `thinking.display` to `"titles"`.